# Decision record: CI identity for the research team's workspace

**Context.** The team's GitHub Actions workflows need Claude API access with no stored credential. We manage the setup with the Anthropic Terraform provider.

**Decision 1: follow the documented example.** It is based on `organization/federated-ci` in the `anthropics/terraform-provider-anthropic` repository and has five resources: `anthropic_workspace`, `anthropic_service_account`, `anthropic_workspace_service_account`, `anthropic_federation_issuer` and `anthropic_federation_rule`. The issuer and rule together let workflows act as the service account.

**Decision 2: import an issuer if one exists.** The GitHub Actions issuer has `issuer_url = "https://token.actions.githubusercontent.com"`, and OIDC discovery supplies its signing keys. If the organization already has such an issuer, we import it and set `name` to its current name. We don't create another. Should that issuer back a rule with the `org:admin` scope, later edits to it happen in the Claude Console.

**Decision 3: match claims.** GitHub Actions writes the token's subject in more than one format, so the rule checks individual claims. Only runs started by a push to this repository's main branch qualify:

```hcl
match = {
  claims = {
    repository_id       = var.github_repository_id
    repository_owner_id = var.github_repository_owner_id
    ref                 = "refs/heads/main"
    event_name          = "push"
  }
}
```

**Decision 4: keep the lifecycle block on the service account.** Next to `name` and `description`, the account sets:

```hcl
lifecycle {
  create_before_destroy = true
}
```

Changing the name replaces the account. The API refuses to archive the old one while a federation rule still targets it, which is why the replacement has to be created first.